**Any way to stop Claude Code caching "model not accessible" results on Bedrock?**

Yes. Set the environment variable `CLAUDE_CODE_SKIP_MODEL_ACCESS_MEMORY` to `1`. In Bash or Zsh:

```bash
export CLAUDE_CODE_SKIP_MODEL_ACCESS_MEMORY=1
```

The refusals in question come from the startup model checks, which Claude Code runs on Amazon Bedrock when it starts, to confirm that your account can use the models it plans to run. Without the variable, a model your account couldn't invoke can be remembered as refused on that machine for up to a day. With `CLAUDE_CODE_SKIP_MODEL_ACCESS_MEMORY=1` set, Claude Code doesn't remember those refusals.